An advertising agency has a cleanup tool that removes old campaign chats and files from Claude. The tool lists them correctly through the Compliance API, but each removal returns a 403 `permission_error`:

```text
Missing required scopes. Got: ['read:compliance_user_data'] Needed: ['delete:compliance_user_data']
```

`Got:` shows the scopes (permissions) on the key, and `Needed:` shows the one that a delete endpoint requires. Compliance API `DELETE` endpoints on chats, files, projects or code artifacts need a Compliance Access Key with `delete:compliance_user_data`. That scope is separate from `read:compliance_user_data` so that read-only audit keys cannot delete content, which is why listing works while removal fails.

A Compliance Access Key's scopes are fixed at creation. The developer creates a new key with `delete:compliance_user_data` selected and sends the delete requests with it.